If spoliation (loss or destruction of evidence) is argued later, a company will be judged on the preservation record created by its hold's scope, custodian list and timing. On that reasoning, the Litigation Counsel plugin (`litigation-legal`) in anthropics/claude-for-legal lets a non-lawyer draft and scope a hold ungated but stops at issuance. Claude must ask about attorney review and needs an explicit yes before sending the notice. The `/legal-hold` skill applies this whenever `## Who's using this` in `CLAUDE.md` gives the Role as Non-lawyer.